Convex Backend is a plugin listed on the Claude marketplace, and its maker is Convex. The listing describes it as a "Convex backend skill for building reactive, type-safe, production-grade backends." Those three qualities, reactive, type-safe and production-grade, are the listing's own description of the kind of backend the skill is meant to help build.